Before a team builds an AI agent, Anthropic advises it to bring four groups of stakeholders into alignment: security, legal, compliance and business. The team should also settle which regulations apply, what the agent is meant to accomplish operationally, and what constraints limit the work. This groundwork makes up the first phase, titled "Identify requirements," of the agent implementation workflow in the guide "Zero Trust for AI Agents."